# Finding the right file in claude-desktop-buddy

The claude-desktop-buddy repository from Anthropic holds ESP32 firmware for a desk pet that pairs with the Claude desktop apps over Bluetooth Low Energy (BLE). The firmware lives in `src/`, and this guide matches common reading goals to the files there.

| To study | Open |
| --- | --- |
| The loop, the state machine or the UI screens | `src/main.cpp` |
| Dispatch among ASCII species, or the render helpers | `src/buddy.cpp` |
| The animations of one ASCII species | its file in `src/buddies/` |
| The Nordic UART service and its line-buffered TX/RX | `src/ble_bridge.cpp` |
| The wire protocol and JSON parsing | `src/data.h` |
| The receiver for a pushed folder | `src/xfer.h` |
| GIF decoding and rendering | `src/character.cpp` |
| Stats, settings, owner and species choice | `src/stats.h` |

A species is one of the ASCII pets. The `buddies/` folder gives every species a single file, and each such file contains seven animation functions. The values in `stats.h` are backed by NVS, the storage in which the choice of pet persists. In the description of `ble_bridge.cpp`, TX/RX refers to transmitting and receiving, and both are buffered by line.

Two more folders sit beside `src/` at the top of the repository. Example GIF character packs, which are folders of GIFs with a `manifest.json`, are kept in `characters/`. Generators and converters are kept in `tools/`.